A typo has sat unnoticed in the deployment settings of a bakery's order-taking bot: `ANTHROPIC_PROFILE` names a profile that doesn't exist. The TypeScript service passes no credential in code. After `@anthropic-ai/sdk` is upgraded to v1 (Claude API version `2026-10-21`), its first request throws an `AnthropicError`.

Version 0 skipped a missing profile, which is why the mistake stayed hidden. Version 1 throws on the first request, so the variable has to name a real profile or be removed.

Before removing it, check what comes next in the order. In v1 the workload identity federation variables come before the active profile on disk, the reverse of v0, so the bot may end up with a different credential than it had. Calling `loadConfig()` with no argument follows the same order and throws the same error.